**Q: What fast sanity tests tell me a Zoom UI Toolkit integration is basically working?**

The UI Toolkit 5-Minute Preflight Runbook, in the partner-built Zoom plugin of anthropics/knowledge-work-plugins, lists three "Quick Probes." The first is that the token endpoint returns a JSON token. The second is that `joinSession` succeeds and session events fire. The third is that closing the session cleans up the container without errors. Together they follow a session from getting a token, through joining, to teardown. For the token probe, the runbook supplies a command, and the expected response is valid JSON:

```bash
curl -sS -i "$UI_TOOLKIT_BASE_URL/api/token"
```